Airwallex AgentOS is a plugin listed in the Claude plugin marketplace at claude.com/marketplace/plugins/airwallex-agentos. Its listing says that the plugin brings "Airwallex's global financial infrastructure to Claude." According to the same description, a person using Airwallex AgentOS can orchestrate actions across their Airwallex account by describing what they want in plain language.